**Q: Security review question: what risks do we take on by issuing the proxy certificate ourselves for a Claude Enterprise MCP tunnel on Docker Compose?**

The "Your own server certificate" option brings two responsibilities.

The first is impersonation. Someone who holds a connect token for the tunnel can pose as your proxy if they can also obtain a certificate for your tunnel domain from your certificate authority (CA). For that reason, dedicate the CA to the tunnel.

The second is expiry. A deployment with this option runs neither the setup component nor a renewal job, so nothing in the stack replaces the certificate for you. Renewing the server certificate before it expires is your job.